**One of our customers just closed their account with us. We still have background jobs passing their profile ID to the Claude API. Can I delete the profile now and clean up those jobs later?**

Do it the other way round. An end customer closing their account is just the kind of case that the Claude API's Delete User Profile endpoint, `DELETE /v1/user_profiles/{user_profile_id}`, is meant for, but you should stop sending the profile's ID before you delete it. Update or stop those background jobs first so that none of them passes that customer's `uprof_...` ID anymore. Once the ID is no longer being sent, make the `DELETE` request for that profile.